The `tres-erp-rule-suggestions` skill, part of the TRES Finance plugin for Claude Code, helps users build ERP rules that map crypto transactions to accounting entries. Its Step 4, titled "Discuss with User (Architecture First)", tells Claude not to propose any rules yet. Claude instead settles five architecture decisions with the user in a fixed order: inventory strategy (4a), income/expense strategy (4b), gain/loss and fees (4c), ignore rules (4d) and missing coverage (4e). Rule design begins in Step 5, once these decisions are agreed.